**Permanent deletion stays inside each role's prefixes**

In a customer-held Amazon S3 bucket for Enterprise Frontier Safeguards (EFS), four IAM roles can destroy versions only on their own ground. Media erasure reaches `media/*` and `safeguards-data/media/*`, and verify reaches `verify/*` and `safeguards-data/verify/*`. The transcripts role covers `transcripts/*` under the source identity (`aws:SourceIdentity`) `anthropic-efs-transcripts-removal`, or just `transcripts/test-setup/*` under `anthropic-efs-transcripts-check`. The review role covers `review-cases/*`, `review-summaries/*` and `review-notices/*` under `anthropic-efs-review-removal`. The action scoped this way in the review-only Terraform copy is `s3:DeleteObjectVersion`.